The deprecated Admin API endpoint `GET /v1/organizations/tunnels/{tunnel_id}` (Get Tunnel, which retrieves one MCP tunnel by ID) still serves existing integrations. They continue to work with the `org:manage_tunnels` scope and this beta header:

```
anthropic-beta: mcp-tunnels-2026-05-19
```

That support lasts only for the migration window. After the window, Anthropic will remove the endpoint, which has been superseded by `/v1/tunnels` on the Claude API.